**Restricted compliance configuration: effect on Claude Tag API requests**

"Restricted compliance configuration" names a category of organization setup, and zero data retention is one member of it. For the Claude Tag API, the beta API that configures and audits Claude's behavior in Slack channels and workspaces, this category narrows what an organization may send. Such an organization is limited to `GET` and `DELETE` requests. The limit applies on top of the basic requirement that the organization be on Claude Enterprise.